Streaming thinking summaries reaches beyond the Claude API itself. The feature, which streams a summary of Claude's thinking when `display` is `"summarized"`, is also stable on Amazon Bedrock, Amazon Bedrock (bedrock-runtime), Claude Platform on AWS and Microsoft Foundry. Claude Models on Google Cloud supports it as stable in both forms, Anthropic managed and Google managed.